A site reliability engineer, Nkechi, wants Claude Code to keep checking on a slow rollout and decide its own pace, so she doesn't have to retype the same request. Her team uses Vertex, and she remembers hearing that some repeating modes were not always on offer, so she has been re-prompting by hand.

The `/loop` command covers this. Claude Code 2.1.248 (August 27, 2026) changed it so that two behaviors were always available: the self-paced dynamic mode, and the autonomous default that applies when no prompt is given. The change explicitly included Bedrock, Vertex and Foundry.

With 2.1.248 or later installed, Nkechi can use the self-paced mode of `/loop` in her Vertex session, or enter `/loop` with no prompt to get the autonomous default.